**Three credential sources, zero constructor arguments (Ruby)**

A developer testing Claude Managed Agents code on a laptop can supply credentials in any of three ways without editing the Ruby program: set `ANTHROPIC_API_KEY`, set `ANTHROPIC_AUTH_TOKEN`, or sign in with `ant auth login` so that a profile exists. Writing the key into the code is the thing to avoid. The Ruby SDK picks credentials up from the environment when the client is built with an empty argument list, which is the recommended setup for local work. With gem versions through at least 2.22.0, a CLI sign-in is never renewed by the client.

```ruby
client = Anthropic::Client.new
```